**Why candidate binders are batched into cluster jobs**

Scoring one additional protein complex is cheaper than loading the model that does the scoring. That cost difference is why candidates are grouped into batches, with each tool receiving a single job per batch and never a job per candidate. Parallel jobs are capped at whatever GPU quota the user has stated, and the Claude Code session spends the wait on long background steps reviewing earlier output and updating the report. These instructions form rule 4 for cluster runs (Route B) of Binder Gauntlet in Anthropic's anthropics/life-sciences repository.